**Exercise set: interpreting `stop_details` on Claude Messages API responses**

The `stop_details` object describes why a response stopped. Work through each exercise before reading its answer. The JSON shows excerpts, not whole responses.

*Exercise 1.* Should the client wait for these values to be filled in?

```json
{"stop_reason": "refusal", "stop_details": {"category": null, "explanation": null}}
```

No. A refusal that fits no named category has `null` in both fields, and they stay that way. The code that switches on `category` needs a branch for `null` and must tolerate unfamiliar values too. Any `explanation` text is meant for display and shouldn't be parsed.

*Exercise 2.* Was this request refused?

```json
{"stop_reason": "tool_use", "stop_details": {"type": "tool_use"}}
```

It wasn't. Normally any stop reason other than `refusal` comes with `stop_details: null`, so this excerpt points to Resumable Messages being on. That feature adds the object to every response and copies `stop_reason` into `type`. A test for a non-null `stop_details` would misread this response.

*Exercise 3.* A refusal has no `recommended_model`. What is one thing to check in the request?

Check whether it set `fallbacks`, because the field appears only on requests that did. When a model is recommended, the name is a hint: the same request might not be valid for that model.

*Exercise 4.* One service sees `fallback_credit_token` and `fallback_has_prefill_claim` in its refusals, and another doesn't. What would explain the difference?

Those two fields accompany the fallback credit betas. The first service is using one of those betas, so the second service's beta settings are the place to look.